**Q: Can a workflow phase be left dangling? I archived a Managed Agents session mid-run and never saw the phase close.**

The phase did close, but the event never reached your stream. Claude Managed Agents dynamic workflows (beta) make two promises here. Every phase that starts also ends, and a phase still open when the run ends gets its `workflow_run.phase_ended` before the run's `workflow_run.status_ended`.

Archiving changes delivery. After the session is archived, neither of those events arrives on the stream. To read them, list the session's events, where you'll find the phase's end and the run's end.